**Changing one tag without resending the rest**

Amara's script first collects every tag on a credential store, edits one, and sends the entire set back, because she fears that leaving a tag out will erase it. She also has no idea how to remove a tag she no longer wants.

The store is a vault in the Claude API's Managed Agents beta, holding credentials for agents during sessions. On Update a Vault (`POST /v1/vaults/{vault_id}`), the optional `metadata` parameter, a map or null, acts as a patch. A key given a string is upserted, meaning added if new or overwritten if present. A key given null is deleted. Keys left out of the request stay as they were.

```json
{
  "metadata": {
    "environment": "production",
    "old_owner": null
  }
}
```

This request sets `environment`, removes `old_owner`, and leaves Amara's other tags untouched.